**`PostToolUse` with a `Bash` matcher: a command log for Claude Code**

A Claude Code `PostToolUse` hook with the matcher `Bash` runs after a Bash command succeeds. The hook receives event data as JSON on stdin, where `tool_input.command` contains what ran. In this configuration `jq -r` extracts only that string and `>>` appends it to a log file:

```json
{
  "hooks": {
    "PostToolUse": [
      {
        "matcher": "Bash",
        "hooks": [
          {
            "type": "command",
            "command": "jq -r '.tool_input.command' >> ~/.claude/command-log.txt"
          }
        ]
      }
    ]
  }
}
```